**Code review: a route-to-permission lookup table in Python**

A developer building on Claude Models on Google Cloud (Anthropic managed) wrote a plain Python dictionary so that an HTTP 403 error could be matched to the missing Google Cloud IAM permission. Each API route needs exactly one permission from the `claude.googleapis.com` service.

```python
REQUIRED = {
    "GET /v1/organizations/usage_report/messages": "usageAnalytics.list",
    "GET /v1/organizations/analytics/usage": "usageAnalytics.list",
    "GET /v1/organizations/analytics/cost": "usageAnalytics.list",
    "GET /v1/deployment_runs": "deployments.list",
    "DELETE /v1/memory_stores/{memory_store_id}/memories/{memory_id}": "memoryStores.delete",
    "POST /v1/memory_stores/{memory_store_id}/memory_versions/{memory_version_id}/redact": "memoryStores.update",
}
```

**First two entries: approved.** Sharing `usageAnalytics.list` is correct, because that single permission authorizes both usage routes. Among the predefined roles it comes only with `roles/claude.admin`.

**Cost entry: change it.** Spend data has a permission of its own, `costAnalytics.list`. The usage permission doesn't cover it. It is also Admin-only among the predefined roles.

**Deployment runs entry: change it.** The route returns a list, yet it is authorized by `deployments.get`. That permission also covers `GET /v1/deployment_runs/{deployment_run_id}` and `GET /v1/deployments/{deployment_id}`, and `roles/claude.viewer` includes it.

**Memory deletion entry: change it.** Individual memories carry no permissions of their own, so removing one counts as an update to its store and needs `memoryStores.update`. Creating or changing a memory needs the same permission, while reading memories or version history needs `memoryStores.get`.

**Redact entry: approved.** Redacting a memory version needs `memoryStores.update`, which the Admin and User roles hold and the Viewer role doesn't.

The three corrected lines:

```python
    "GET /v1/organizations/analytics/cost": "costAnalytics.list",
    "GET /v1/deployment_runs": "deployments.get",
    "DELETE /v1/memory_stores/{memory_store_id}/memories/{memory_id}": "memoryStores.update",
```